**Claude Tag API keys and their scopes**

`read:claude_tag` and `write:claude_tag` are the two scopes to give an API key for the Claude Tag API, a beta for Claude Enterprise organizations that manages Claude's settings in Slack channels. The key is created in claude.ai under **Organization settings > API**, and only the organization's primary owner can create it. The write scope reaches further than channel settings: a key with `write:claude_tag` can also change credentials and network access, and it can delete a channel's data. Limit who holds such a key.